The API keys page at admin.claude.com, part of Claude centralized management (beta on Enterprise plans), is where parent organization owners and admins handle parent-level Compliance API keys. They can create these keys there. They can also see, disable and delete parent-level keys that were created from any child organization, which is an individual Claude organization under the parent. Child organizations can still create keys for their own organization.